**Worked example: a hand-written log hygiene check in Claude Code**

Suppose a developer keeps making one correction to Claude's error handling: adding a missing request ID to logs and removing the request body. Delba de Oliveira's July 22, 2026 article on verification loops, cycles in which Claude checks and tries to fix its own work, holds that anything repeatedly enforced by hand qualifies for capture. The check need not be qualitative: the article cites "Reject any migration that drops a column without a backfill step" as a deterministic rule that a project-specific linter will catch and no generic one will.

A skill can be hand-written by dropping a markdown file in `.claude/skills/` inside the project. The article's example is this file:

```markdown
# .claude/skills/verify-log-hygiene/SKILL.md
---
name: verify-log-hygiene
description: Check that error logs include the request ID and never
  include the request body. Use when the diff touches error handling
  or logging.
allowed-tools: [Read, Edit, Grep]
---
Read the error-handling paths in the current diff.

For each log call on an error path, confirm it includes the request ID
and does not pass the request body, headers, or any user-supplied payload.

Report each violation with file:line, then fix it: add the request ID
where it's missing and strip the payload from the log call.
```

This is the simplest form a verification skill takes: a few lines of frontmatter plus a body. The frontmatter, between the `---` lines, holds `name`, `description` and `allowed-tools`. The description says when to use the skill, namely for diffs that touch error handling or logging. The body tells Claude what to read, what to confirm on each log call, how to report a violation (file:line) and how to fix it.